**`5xx` or network drop during a refresh**

A `5xx` response, or a network drop after the request went out, means a Linked billing token refresh (Claude Platform OAuth, beta) might have worked. The exception is a `503` refusal, marked by `retry-after` and a top-level `"type": "error"`. Send the refresh once more, right away: `auth.claude.com` must receive it within 30 seconds of replacing the token. Count from when you sent the first request and leave time for arrival. If new tokens come back, store them and use only them. After any other result, no answer, or a missed deadline, don't send the token again.